A hospital research IT coordinator wants to remove an old analysis program from Windows laptops quietly, overnight, without destroying the projects that scientists haven't yet carried over.

A plain uninstall of the now-closed Claude Science desktop app does what she needs. On Windows there are three ways to run it: from Windows **Settings**, with the command below, or with the uninstall entry's `QuietUninstallString`.

```
claude-science uninstall
```

All three remove the program and the sandbox state, and all three keep the data directory and `%LOCALAPPDATA%\ClaudeScience`. Members' conversations, artifacts and workspace files therefore remain on disk. She must leave the `--purge` flag out of her script, because `claude-science uninstall --purge` permanently deletes the member's data. Claude Science now lives in Claude, and members add their saved work at claude.ai/move-claude-science.